**So I've got a rough idea for our portal, and I've been told to turn it into an intent.md with Claude. I've never written requirements in my life. How do I even begin?**

Describe the problem to Claude the way you would normally say it. Anthropic's AI-native SDLC playbook requires no formal language for starting an intent.md, the Markdown proto-spec that opens the development process. You might explain what you cannot do today, who the idea affects, what better would look like, or what is out of scope.

Next, keep brainstorming until the idea is concrete. In that conversation Claude takes the part of an analyst, asking about scope, users, constraints, and what success looks like.